A ferry operator's Java app summarizes crew logbooks with `claude-opus-5-6`. Its data class hides fields behind accessors. One accessor, `getDeparturePort()`, follows the usual naming pattern. The other was written in a shorter style as `delayReason()`. The developer wants to know which JSON keys will result.

When the Claude Java SDK derives a schema for structured outputs (JSON replies shaped by a schema), a `private` field exposed by a `public` getter takes its property name from the getter. `getMyValue()` yields `"myValue"`, so `getDeparturePort()` yields `"departurePort"`. A getter with a non-conventional name needs `@JsonProperty` on the method:

```java
static class LogSummary {
    private String departurePort;
    private String delayReason;

    public String getDeparturePort() { return departurePort; }

    @JsonProperty
    public String delayReason() { return delayReason; }
}
```

The annotation lets `delayReason()` keep its name while serving as a schema property. Both properties are marked required, as in every class-derived Java schema.